Teams moving from Claude Sonnet 4.6 to Claude Sonnet 5 have a measured way to spend less while holding quality steady. Anthropic ran 44 support tickets through system prompts carrying habits from older models, then through cleaned versions. The cleaned prompts cost 14% less per ticket on Claude Sonnet 5, and any accuracy differences fell within noise, so the result was a saving and not a quality gain. The cleanup step is a prompt audit against the model being run.